Kwame operates a gateway in front of a Model Context Protocol (MCP) server. To save effort, he configured it to stamp one fixed version header on all traffic. Some clients now get `400 Bad Request` even though their request bodies look fine.

The likely cause is a mismatch rule in SEP-2575, an MCP proposal created on 2025-06-18. On HTTP, a request states its protocol version in two places: the `MCP-Protocol-Version` header and the `io.modelcontextprotocol/protocolVersion` key in the payload's `_meta` field. The header value MUST match the `_meta` value. When they differ, the server MUST return `400 Bad Request`, with SEP-2243 as the related reference.

Kwame's fix is to stop overwriting the header and let each client's value through, so both places agree. SEP-2575 is Final and records the design as accepted, while the current MCP specification is the authority.